How does a request on Claude Platform signal that it wants a capability the standard API doesn't include yet? It carries a specific value, such as `dreaming-2026-04-21` in the case of dreams, the research preview memory-curation jobs of Claude Managed Agents. Sending that kind of value is how a developer gains early use of experimental features and of new model capabilities. Values that play this role are known as beta headers, and the SDK sets the right one on each dream call.